`max_uses` and `max_tokens` are independent integer caps on the Claude Messages API advisor tool (beta), through which an executor model consults an advisor model. `max_uses` counts calls per turn and is unlimited by default; when a turn is resumed with a resumption token, it applies per request instead. `max_tokens` bounds each call's output, has a minimum of 1024, and defaults to the advisor model's output cap. Managed Agents offers neither option.

```json
{
  "type": "advisor_20260301",
  "name": "advisor",
  "model": "claude-opus-5-6",
  "max_uses": 3,
  "max_tokens": 2048
}
```